**The pin rule for `auto_install` and `required`**

`auto_install` and `required`, the two `installationPreference` values that install plugins automatically in Claude Desktop on 3P (third-party deployments), need a pin when the `allowedPluginMarketplaces` entry points to a public host. The pin is a full commit SHA in `ref`, or `manifestSha256` when `source` is `url`. There are two exceptions: private repositories fetched with a credential need no pin, and neither do four marketplaces that Anthropic curates, used with no `ref`.

```json
{
  "source": "github",
  "repo": "example-org/public-plugins",
  "installationPreference": "required",
  "ref": "<full commit SHA>"
}
```